**Charter history of the MCP Authorization Interest Group**

The Model Context Protocol (MCP) Authorization Interest Group received its initial charter on 2026-06-02. On 2026-08-17 it was re-chartered as the single venue and channel for authorization work: its calls became agenda-driven, feedback on SEPs (proposals in MCP's SEP process) came into scope, and the `#auth-wg-*` channels and the Enterprise-Managed Authorization Interest Group were folded in. On 2026-11-10 the charter's statements about SEP sponsorship were changed to defer to the SEP guidelines.